**Q: My manager wants us to build "an agent" with the Claude API because it sounds impressive. Should agents be our default?**

They shouldn't. The general recommendation is to implement workflows wherever possible and resort to agents only when they are truly required. A workflow is a predefined series of calls to Claude for a known problem, while an agent gives Claude basic tools and leaves the plan to it.

Your primary goal as an engineer is to solve problems reliably. Users probably don't care that you built a fancy agent, because what they want is a product that works consistently. An agent becomes justified when the exact requirements can't be determined in advance.